If a workspace in the Claude Console loses some features and gains Access Transparency, one possible cause is an attached encryption key of your own. Access Transparency may be switched on for the workspace at attachment, and you can't switch it off afterward. Both effects come with attaching a customer-managed key (CMEK), a key kept in AWS KMS, Google Cloud KMS or Azure Key Vault that Anthropic encrypts your data with.